When Claude Code authentication is taken care of externally, through API keys or `apiKeyHelper`, it can make sense to hide the `/login` command from users. The environment variable for that is `DISABLE_LOGIN_COMMAND`, given the value `1`. Hiding `/logout` has its own variable, `DISABLE_LOGOUT_COMMAND`, which takes the same value. Listed under `env` in `~/.claude/settings.json`, they apply each time `claude` runs:

```json
{
  "env": {
    "DISABLE_LOGIN_COMMAND": "1",
    "DISABLE_LOGOUT_COMMAND": "1"
  }
}
```